**Conditions on Attach Bundle (Claude Tag API, beta)**

Attach Bundle attaches a Claude Tag Bundle to a Slack channel or a Slack workspace, and it places two limits on where the Bundle can go.

```
POST /v1/organizations/claude_tag/bundles/{bundle_id}/targets
```

First, the channel or workspace must already be set up, because attaching never sets a channel up. Second, a group direct message takes no Bundle, and a request to attach one to it returns 400.